# Decision guide: giving a team one Claude Code cloud environment

On Team and Enterprise plans, an Owner can make a cloud environment available to every member of the organization, so the team's cloud sessions run on one configuration. There are two ways to do it.

| Situation | Approach |
| --- | --- |
| No suitable environment exists yet | Create a shared environment |
| One of the Owner's own environments already has the right setup | Share that personal environment |
| The candidate is the Owner's **Default** environment | Create a shared one, because **Default** can't be shared |

**Creating.** Use the **Cloud environments** page in admin settings (claude.ai/admin-settings). A shared environment has a name, a network access level, environment variables in `.env` format, and a setup script. Later edits and archiving happen on the same page.

**Sharing.** Open the personal environment for editing in the environment selector and share it from the **Who can use it** row. Its ID doesn't change, which leaves the sessions and scheduled tasks that already use it unaffected. All members can then see it and start sessions in it.

**Who does the work?** The Owner role manages everything on the **Cloud environments** page, self-hosted environments included. The Admin role can't open the page.

**What do members see?** Shared environments can appear in each member's environment selector. The settings icon there shows a summary of the configuration, and that summary is read-only for everyone, even Owners.

**Does either route set the default?** Choosing the organization's default environment is a separate step. Owners do it at claude.ai/admin-settings/claude-code.